Hand-fired runs are not left out of a deployment's history in Claude Managed Agents (beta). Each attempt to trigger a cron-scheduled deployment produces a `deployment_run` record, and that holds for an on-demand attempt as much as for a scheduled one. The on-demand kind has `trigger_context.type` equal to `"manual"`. It comes from a `POST` to `/v1/deployments/{deployment_id}/run`, the operation called RunDeployment, which the Python and TypeScript SDKs expose as `client.beta.deployments.run`.